**Q: I assumed that once I approve the draft, the `/demand-draft` skill in claude-for-legal's litigation-legal plugin sends the demand letter to the other side for me. It does, doesn't it?**

It does not. Sending the letter is the first item on the skill's list of things it does not do, stated as: "Drafting only. The user sends." Your approval leads to the letter being written as a .docx file, along with a post-send checklist, and delivery remains your job. The skill also tells Claude to attach a reviewer-facing note to the draft saying that it is for attorney review and is not ready to send, and that a licensed attorney reviews, edits and takes professional responsibility before it goes out.